To fill occasional gaps, a developer at a library-software firm reruns last week's export by hand every Monday. The firm's pipeline reads the whole Compliance API Activity Feed moving forward only, and Security posture activities, which record changes to attestations about security controls, sometimes become queryable after it has passed their timestamp.

Two scheduled re-reads replace the chore, and a full-feed integration should add both. On every run, for example every 5 minutes, it sends this query to `GET /v1/compliance/activities`:

```text
activity_types[]=org_security_control_attestation_updated
& created_at.gte={now - 4 hours}
& order=asc
& limit=5000
```

It pages by passing `last_id` as `after_id` while `has_more` is true, and drops any `id` already stored.

Once a day, the same loop runs with 15 days in place of 4 hours. The daily pass reads activities that become queryable up to 14 days after their `created_at`, plus those missed when runs fail or stop for longer than 4 hours.